**Q: How would you catch people in a Claude Enterprise org whose spending suddenly spiked compared with last week?**

Compare two consecutive weeks per member. Pull the trailing 2 weeks of cost from the Usage and Cost Analytics API with `time_bucket_width="1d"` and `group_by=["actor"]`, which yields daily rows for each member. Collect the rows by `group.actor.user_id`, then compute two sums per person: the latest 7 days and the 7 days before that.

Flag anyone whose recent sum exceeds the earlier one by a multiple you select, such as three. For each flagged member, either change their cap through the Spend Limits API with `POST /v1/organizations/spend_limits` or get in touch with them. The cost query needs `read:analytics`, and the cap change needs `write:spend_limits`.